One agency maintains two Claude-powered tools for the same museum. The exhibit-label writer has no scoring at all, while the visitor-question router is tested against a graded set of questions. Asked to cut costs on both, the lead developer wonders whether a single plan will do.

It won't, because the right moment for a model change depends on whether an eval (a test that measures quality) exists. For the router, the eval can detect that a stronger model at lower effort is the cheaper configuration, so the walk across model and effort combinations comes early, after the caching check and the prompt audit. For the label writer, nothing would reveal a drop in quality, which makes a model swap the riskiest change. There it goes last, behind caching, input trim, agent-loop hygiene, output, batch and effort.